Claude Fable 5.2, Claude Sonnet 5.6, and Claude Haiku 5.5 sit alongside Claude Opus 5.6 in the current Claude lineup. Per million input / output tokens, Fable 5.2 costs $8 / $40, Sonnet 5.6 costs $2 / $10, and Haiku 5.5 starts from $0.10 / $0.50. Adaptive thinking is always on for Fable 5.2 and Sonnet 5.6, and Haiku 5.5 supports adaptive thinking as well. Sonnet 5.6 has an October 2026 knowledge cutoff, while the other two have June 2026. All three offer 1M context and 128K max output.